When typing @ in a Claude Desktop on 3P (third-party) chat shows no Google Drive or Box files although the feature is switched on, three conditions can explain it. Persistent MCP tool approvals may be disabled, with `mcpPersistentAlwaysAllowEnabled` at `false`. The server's `toolPolicy` may block the search tool or ask for it. Or the organization may be an Admin Console organization under HIPAA. Each of these empties the file list offered by `mcpFileMentionsEnabled`, the key labeled "Let members add files with @".